**`isClaudeCodeForDesktopEnabled` and `secureVmFeaturesEnabled`**

`isClaudeCodeForDesktopEnabled` and `secureVmFeaturesEnabled` are Boolean policy keys that Team and Enterprise administrators use to control two parts of Claude Desktop. The first enables Claude Code access in the desktop app, and the second enables Cowork access there. Both default to true. This Windows command sets the Claude Code key machine-wide as a DWord:

```powershell
Set-ItemProperty -Path "HKLM:\SOFTWARE\Policies\Claude" -Name "isClaudeCodeForDesktopEnabled" -Value 1 -Type DWord
```